**Q: Our developers keep pasting tickets and error logs into Claude Code by hand. Can it connect to those systems, and does each person have to set that up alone?**

Use MCP, an open standard, which gives Claude Code more information through connections to systems such as ticket management tools or error logs. Individual setup isn't the recommended route for an organization. Have one central team configure the MCP servers and check a `.mcp.json` configuration into the codebase. Because the file lives in the codebase, all users benefit from the work of that one team. In your case, the central team would configure MCP servers for the ticket system and the error logs, then commit the `.mcp.json` file.